**Q: Okay, this is bugging me. My PDF skill's description matches perfectly, but when I type "read this PDF" Claude just does it and ignores the skill. Is the description broken?**

Not necessarily. The skill-creator skill in Anthropic's claude-plugins-official repository says that Claude only consults skills for tasks it can't easily handle on its own. It uses "read this PDF" as its example: a simple, one-step query like that may not trigger a skill even when the description matches perfectly, because Claude can handle it directly with basic tools. By the same account, complex, multi-step or specialized queries reliably trigger skills when the description matches.